# Briefing: limits, defaults and type names in the computer toolset

This briefing covers points to check when handling the `key`, `hold_key` and `left_click` actions of the computer toolset, a set of mouse and keyboard actions in the Claude API's beta Messages reference.

**Hold time is capped.** `BetaComputerHoldKeyInput`, the input of `hold_key`, has two fields. The `text` string is the key or key-combination to hold, and `duration` is the number of seconds to hold it, with a maximum of 300. This input sits exactly at the limit:

```json
{ "text": "Down", "duration": 300 }
```

**Capitalization of key names does not matter.** The `key` action treats key names as case-insensitive. Supported common names include the arrows "Up", "Down", "Left" and "Right", the navigation keys "Home", "End", "Page_Up" and "Page_Down", and also "Return", "Tab", "Escape", "Delete" and "BackSpace".

**A click may come without a position.** `BetaComputerLeftClickInput`, the input of `left_click`, clicks the left mouse button at a specified (x, y) pixel coordinate. An input that omits `coordinate` means a click at the current cursor position.

**Input types and config types are different objects.** A type ending in `Input` describes what an action is asked to do. A type ending in `Config` holds the config overrides for one action. The pairings include these:

| Action | Config override object |
|---|---|
| `hold_key` | `BetaComputerHoldKeyConfig` |
| `key` | `BetaComputerKeyConfig` |
| `left_click` | `BetaComputerLeftClickConfig` |
| `left_click_drag` | `BetaComputerLeftClickDragConfig` |

The names for `left_click` and `left_click_drag` differ only by the word `Drag`, and each refers to a separate object.